`data-studio-calculated-fields` is a skill in the Data Studio Skills - Automations.app plugin, which the Claude marketplace lists for building and auditing Google Data Studio (formerly Looker Studio) dashboards. The skill both writes and validates Data Studio calculated fields. Its listed uses are KPIs, weighted ratios, CASE groups, and null-aware comparisons.